**What `"thinking.type.disabled" is not supported for this model` tells you about the model**

This Claude API message, which comes with a 400 `invalid_request_error`, identifies a model whose thinking is always on:

```text
"thinking.type.disabled" is not supported for this model. Use "thinking.type.adaptive" and to minimize thinking, set "output_config.effort" to "low".
```

The trigger is `thinking: {"type": "disabled"}` in the request. Deleting the `thinking` field resolves it, and the model then runs with adaptive thinking. The C# and Go SDKs spell that field `Thinking`.